A museum's exhibit question-and-answer kiosk calls the Claude API, and a developer spent the agreed budget looking for a faster setup. Every faster option missed the quality bar or exceeded the cost limit. He feels pressure to recommend something anyway.

A measured latency search picks two results on the eval. One is the fastest eligible configuration costing no more per task than today, and the other is the fastest eligible one within the cost limit. Eligible means clearing the quality bar, holding any limit on a second latency measure and sitting within the cost limit. The baseline, which is the current setup, can win both.

When the baseline is both results, the finding is "no changes recommended". He reports that, and still lists the levers not tried, configurations not run and combinations not crossed, each with its expected size and cost to test.